**Checklist after renaming a mid-conversation tool that displaced the wait tool**

Renaming may not finish the job. Check whether a `tool_removal` block withdrew the async wait tool too; if so, it needs adding back. Check whether the conversation runs on a message thread, in which case it has to be replayed in a new create request. Plan for costs if the edited `system` message was already sent to the Claude Messages API: the prompt cache is invalid from there onward, and the prefix check can fail for thinking blocks that follow. These points apply to a custom `wait` tool defined by `tool_addition`.